# Porting notes: workspace error handling across Java, PHP, C# and Go

Teams that manage Enterprise Frontier Safeguards (beta) customer-owned storage through the Admin API sometimes move their workspace tooling from one language to another. One name changes in the move, and two recovery rules must survive it.

## The name

A workspace's bucket is set through the field `safeguards_storage`. Its spelling depends on the language:

| Language | Field |
| --- | --- |
| Java, PHP | `safeguardsStorage` |
| C#, Go | `SafeguardsStorage` |

## Rule 1: partly saved changes are resent

A response can report that some of the request's changes might have been saved while others weren't. Read its message before acting. When the message asks you to set `safeguards_storage` to `none` first, do so, using your language's spelling of the field. Then send the original request again. Whatever was already saved isn't repeated.

## Rule 2: an incomplete create is never resent

`workspace_created_incomplete`, returned to a create request, means that the workspace exists. Repeating the create would leave you with two workspaces. Follow the message in the response, which usually directs you to update the workspace whose ID is in `error.details.workspace_id`.

One exception applies. For an organization with Legacy Zero Data Retention (ZDR), a message to update the workspace calls for a different action: archive that workspace, then create a new one.

## What to look for in the port

Check that the ported code keeps these two paths separate. A shared handler for "incomplete" responses that always resends would handle Rule 1 and break Rule 2.